One cause lies with the certificate authority, one with naming, and two with the server certificate. On a Claude Enterprise MCP tunnel, the CA may not be active on the tunnel. A route may have an underscore in its name. The server certificate may be past its expiry, or, if it is your own, it may fall short of a requirement. Any of these can lead Anthropic to reject the proxy's certificate, and the proxy then logs `tls handshake failed` for each request.